**Whose name is on a project's sessions?**

The project owner is the person the Claude Compliance API reports in `user` for the remote sessions behind a new-projects-experience project's conversation and threads, and `agent_id` stays `null`. A conversation or thread can span more than one session, all tied together by the project's ID in `claude_project_id`. When a thread runs on someone's own machine, the local session endpoints can return it as well, and nothing in either record points to the other. Claude Enterprise integrations recognize these remote records by a `product_surface` of `claude_projects`.